# Tutorial: a terminal trip planner that keeps its history short

This Python program answers a list of travel questions with Claude Opus 5.6. It uses on-demand compaction, a Claude API beta in which the application asks for a summary and then continues from it.

```python
import anthropic

client = anthropic.Anthropic()
SYSTEM = "You help plan a cycling trip."
COMPACT_AT_TOKENS = 2000

def plan(questions):
    history = []
    for turn, question in enumerate(questions, start=1):
        history.append({"role": "user", "content": question})
        response = client.beta.messages.create(
            model="claude-opus-5-6",
            max_tokens=8192,
            system=SYSTEM,
            betas=["compact-2026-09-04"],
            messages=history,
        )
        history.append({"role": "assistant", "content": response.content})

        used = response.usage.input_tokens + response.usage.output_tokens
        if used > COMPACT_AT_TOKENS and turn < len(questions):
            summary = client.beta.messages.create(
                model="claude-opus-5-6",
                max_tokens=16000,
                system=SYSTEM,
                betas=["compact-2026-09-04"],
                messages=history,
                compaction={"type": "summarize"},
            )
            if summary.stop_reason == "compaction":
                history = [{"role": "assistant", "content": summary.content}]
    return history
```

**Step 1: take a turn.** The question and the reply both join `history`.

**Step 2: size the conversation.** `used` adds output tokens to input tokens, since the following request resends the reply.

**Step 3: decide.** Compaction runs only if `used` is over the limit and a question remains. The value 2,000 is a demonstration setting. Replace it with one near the real input budget, and compact early: the messages being summarized must still fit the model's context window.

**Step 4: ask for the summary.** The model and system prompt match the normal call, with `compaction` added and `max_tokens` at 16,000.

**Step 5: swap only on success.** The stop reason is checked before the content is used. A value of `"compaction"` means the returned message replaces the whole list. Otherwise `history` stays as it was, and the loop asks again once the next turn is done.